# Worked example: joining a Zoom meeting with Meeting SDK Component View

The "Custom Meeting UI (Web)" guide in the Zoom plugin, a partner-built plugin in Anthropic's knowledge-work-plugins repository, gives this minimal JavaScript for embedding a real Zoom meeting in a web page.

```javascript
import ZoomMtgEmbedded from '@zoom/meetingsdk/embedded';

const client = ZoomMtgEmbedded.createClient();

export async function joinEmbeddedMeeting({
  meetingNumber,
  userName,
  password,
}) {
  const res = await fetch('/api/signature', {
    method: 'POST',
    headers: { 'Content-Type': 'application/json' },
    body: JSON.stringify({ meetingNumber, role: 0 }),
  });

  if (!res.ok) {
    throw new Error(`signature_fetch_failed:${res.status}`);
  }

  const { signature, sdkKey } = await res.json();

  await client.init({
    zoomAppRoot: document.getElementById('meetingSDKElement'),
    language: 'en-US',
    patchJsMedia: true,
    leaveOnPageUnload: true,
  });

  await client.join({
    signature,
    sdkKey,
    meetingNumber,
    userName,
    password,
  });
}
```

Component View, the Meeting SDK option that renders the meeting inside your page layout, comes from the `@zoom/meetingsdk/embedded` import, and `ZoomMtgEmbedded.createClient()` produces the client.

Before touching the meeting, the function asks its own backend for credentials. It sends a POST to `/api/signature` whose JSON body holds `meetingNumber` and `role: 0`. A response that is not OK raises an error reading `signature_fetch_failed:` followed by the HTTP status. A good response supplies two values, `signature` and `sdkKey`.

Initialization comes next. `client.init` receives the element with the id `meetingSDKElement` as `zoomAppRoot`, sets `language` to `'en-US'`, and turns on both `patchJsMedia` and `leaveOnPageUnload`. The call is awaited, so `client.join` runs only afterwards.

The last argument field deserves care. In Component View the meeting password goes to `client.join` under the name `password`, not `passWord`, and the guide counts using the wrong field name for the view among its common failure points.